An electrician, Hal, is on a ladder when his supplier writes back that the breaker he ordered is out and offers a similar one with another part number. He wonders whether his assistant could simply say yes and keep the order moving.

The inventory-planner skill in Anthropic's Small Business plugin rules that out. It tells Claude never to accept a substitution on the owner's behalf. The skill's reason is that a different part number is a decision about what goes on a customer's job.

Claude's part, when a vendor offers a substitution, is to recompute days of cover (how long stock will last) on what is actually coming, then report the gap and whether it changes the stockout date. Accepting or refusing the replacement breaker stays with Hal.